An engineer at a logistics startup is building a tool that pulls fields out of thousands of shipping invoices a day. His spreadsheet ranks candidate models by one column, the price per token, and he is about to pick the top row.

Choosing a Claude model means evaluating three things across the Claude model family: capability, speed, and cost. The most capable model can be too expensive at scale, while the least expensive can fall short on quality. From lowest to highest cost and capability, the newest models in Anthropic's cost measurements are Claude Haiku 5.5, Claude Sonnet 5.5, Claude Opus 5.5, and Claude Fable 5.2.

He should compare candidates on cost per completed task. His work is high in volume and its outputs can be checked, so Anthropic's guidance is to try Claude Haiku 5.5 first. The selection guide is at https://platform.claude.com/docs/en/about-claude/models/choosing-a-model.